**Does Claude 101 stick to the chat app, or will it show me things like the Chrome and Microsoft products too?**

It goes beyond chat. The Claude 101 course on Claude Academy finishes with role-based use cases, which apply Claude to tasks across common roles, and with a tour of five products: Claude Code, Claude Tag, Claude Design, Claude for Microsoft 365, and Claude in Chrome. The two you asked about, Claude in Chrome and Claude for Microsoft 365, are both on that list. This closing part comes after the material on prompting, projects, artifacts, skills, Connectors, Enterprise Search, and Research.